**Q: I keep seeing "presets" mentioned for @Claude in Slack. What are they?**

A preset is a one-click integration template in the admin UI for @Claude, the agent that responds when you tag it in a connected chat surface. That definition comes from the `config-guide` skill of the claude-tag-troubleshoot plugin, in the GitHub repository anthropics/claude-tag-plugins. When an admin selects a preset, it creates the pieces that a common integration needs: the credential, the network rule and, where applicable, the MCP server entries. The admin doesn't have to hand-author each of those pieces. Note the qualifier on the last item: MCP server entries are created only where they apply to that integration.